A valid signature seems like enough to a developer at a campsite-reservation service, who plans to browse Anthropic's public registry, pick a build and let the signing tool vouch for it. The goal is to install the intended release of an MCP tunnel in Claude Enterprise.

The flaw is that older signed releases pass the signature check too, so a passing result doesn't show which release was picked. The version has to come from the MCP tunnel releases page rather than the registry. From there, the developer takes the chart version plus three digests, for the chart, `tunnel-gateway` and `tunnel-client`. Each digest begins with `sha256:`, and these values replace placeholders such as `<chart-digest>`, `<gateway-digest>` and `<client-digest>` in the cosign and build commands.

Should the signing identity change, the releases page also supplies the new value for cosign's `--certificate-identity-regexp` flag.